**Q: Reviewing a pull request for our iOS Zoom Contact Center app. It implements `onService:error:detail:`. I thought that callback had been superseded by a longer one. Am I remembering correctly?**

Yes. The Contact Center versioning reference in the partner-built Zoom plugin, found in Anthropic's knowledge-work-plugins repository, lists this as a notable iOS deprecation. It marks `onService:error:detail:` as deprecated and says to prefer `onService:error:detail:description:`, which adds `description:` at the end of the signature.

```
onService:error:detail:              (deprecated)
onService:error:detail:description:  (preferred)
```

The same reference names two drift patterns worth remembering during a review like this one: legacy snippets show old method signatures, and deprecated callbacks are preserved for backward compatibility even though newer signatures replace them.